**Q: Will Claude delete my stuff while organizing? And if it asks first, how do I stop it from pinging me about obvious junk?**

During a file-organizing task in Claude Desktop, Claude asks before deleting anything that looks important. To cut down on questions, state upfront which file types you always consider junk, such as .tmp files or duplicate downloads:

```
Treat .tmp files and duplicate downloads as junk.
```

Clearer rules let Claude do more of the work without checking in. When the summary arrives, still look over its "Cleaned up" list of removals to confirm that only real junk was deleted.